A Claude Code plugin can still be installed even where the `/plugin` panel refuses to open. With terminal access, `claude plugin install <plugin>@<marketplace>` installs it straight from the shell, or you can launch `claude` and enter `/plugin` at its prompt. VS Code extension users go through the plugin install steps for that extension. Each of these is a fix for the message `/plugin isn't available in this environment`, which appears in places like `claude -p` or the Agent SDK.